A reviewer needs to know where each legal citation came from and which ones to check first. Source tags answer both questions: `[Westlaw]`, `[CourtListener]` and `[user provided]` name the origin, while `[model knowledge — verify]` and `[web search — verify]` mark citations that go to the front of the checking queue. Every case or statute cited still has to be verified on a legal research tool. Thin results from a configured tool lead to options being put to the user, with no quiet supplement from web or model knowledge. These rules belong to the DMCA takedown skill in the ip-legal plugin of Anthropic's claude-for-legal repository.